**400 rows as evidence before a deletion**

Four hundred rows of output is what a learner should see on screen before `list_low_stock` is removed from the inventory agent they are decomposing. Evidence of the same kind is expected elsewhere: a claim of slowness needs a tool-call count taken from the real transcript, and turning on the `forecasting` skill needs a quotation of the handoff-fixing JSON contract in its `SKILL.md`. Claude Code receives these three directions from the CLAUDE.md of StockPilot, Anthropic's Code with Claude 2026 workshop on agent decomposition.